**Someone moved a tagged chat into a project. Its tags vanished from my export, and the Activity Feed shows no tag event. Were they erased?**

They weren't erased. The Claude Enterprise Compliance API returns `tags` as `{}` for any chat that is in a project, and the field never holds the project's tags in their place. If the chat later moves out of the project, `tags` holds the chat's own tags again, for example `{"cost_code": "CC-4410"}`.

The missing event is also expected. Moving a chat into or out of a project doesn't record a `claude_chat_tags_updated` activity, which is the Activity Feed entry for tag changes on a chat. A job that relies only on that activity won't learn that the returned `tags` value changed because of a move.